# Questions Team and Enterprise admins ask about scheduled tasks in Claude

*Do our plans include scheduled tasks?*
Yes. Scheduled tasks, which are saved prompts that Claude runs on a recurring cadence or on demand, are available on Team and Enterprise as well as Pro, Max, and Ultra. They work in Claude Cowork and in the new Claude experience that combines chat and Cowork.

*Who decides whether members can use Cowork?*
Admins of Team and Enterprise organizations control Cowork access with the admin toggle.

*Can members use Cowork away from the desktop app?*
Desktop access covers every paid plan. For web and mobile, Cowork is in beta on Team plans, and Enterprise plans get it only after an owner enables it. Pro, Max, and Ultra subscribers also have it on web and mobile.

*Must a member's computer stay on for a task to run?*
Generally not. Scheduled tasks execute remotely against the member's connectors and the files saved to their Claude account, so a sleeping computer or a closed Claude Desktop app does not interrupt the cadence. A task with a folder picked is the exception: it needs the computer awake and Claude Desktop open.

*What happens to tasks that members created on their own computers?*
On Team and Enterprise plans, they move to the cloud automatically when Cowork in the cloud is turned on. Pro, Max, and Ultra accounts also get the automatic move, and that condition is specific to Team and Enterprise.